Game masters store their tabletop campaign notes in a folder of text files, one per town or character. The app's developer currently pastes every note into each prompt and would rather let Claude look around and open only what it needs.

The `view` command of the Claude API's text editor tool (`str_replace_based_edit_tool`) fits this goal. It lets Claude list what a directory contains, read a whole file, or read a chosen range of lines. It takes three parameters:

* `command`: must be `view`
* `path`: the file or directory to look at
* `view_range` (optional): start and end line numbers, for files only

Claude can request the folder listing, then one note:

```json
{"command": "view", "path": "campaign/"}
```

```json
{"command": "view", "path": "campaign/harbor_town.txt"}
```

The app reads the listing or the file and returns it in a `tool_result` block.